**One of our people posts in Slack all day, yet her Claude Tag message number looks small. Isn't that field supposed to be her total Slack messages?**

It isn't a total. In the response from the Claude API's List User Activity endpoint (`GET /v1/organizations/analytics/users`, Claude Enterprise plan, `read:analytics` key), `claude_tag_metrics.active_message_count` covers only the Slack messages that made the user active in Claude Tag. Four kinds qualify: @-mentions, direct messages, group direct message asks, and thread posts that Claude answered. Any other Slack message she sends is left out, so a low number for a busy poster is plausible.

Note too that `claude_tag_metrics` describes Slack activity by users who have linked a Claude account, and the object is omitted on deployments that do not offer Claude Tag reporting.